Testing an invoice-sorting feature in a bookkeeping product, a developer finds that text typed into the memo field can steer Claude into writing anything, and the product displays the result. A proper repair means rebuilding the display layer, which the team can't schedule for months. The feature has been handled as a non-promptable offering, a classification that needs limits enforced by the product.

The Claude Platform guardrail is to fix gaps in the limit. If you can't fix a gap promptly, treat the offering as promptable.

That leaves the developer two paths. One is a prompt fix, for example having Claude return category IDs through structured outputs for the code to look up, with no open text field displayed. The other is to treat the feature as promptable and meet what that classification requires, as listed in Anthropic's "Requirements for promptable and non-promptable offerings."